Three reads can fail with `404` on a Slack workspace that is rightfully yours in the Claude Tag API (beta, Claude Enterprise only): a List Slack Workspaces call filtered by `slack_workspace_id`, a listing of the workspace's channels, and a lookup of one of its channels that isn't set up. This happens when the workspace has no Claude Tag settings record yet and you own it only through an Enterprise Grid. An active Grid connection gives your organization each Grid workspace not connected by another organization, and normal handling starts once that workspace is set up.